New regulations, policy changes and compliance requirements in an industry are researched by Anthropic's research-agent demo under the heading Regulatory and Policy. Shifting preferences, new use cases and changing expectations have a different home, the heading Consumer/Business Behavior. These two headings are among the seven in the framework that the `/market-trends` slash command lays out in the GitHub repository anthropics/claude-agent-sdk-demos.